A cancellation message in the Model Context Protocol (MCP) can reach the other side too late, once the request it names has completed. Version 2026-07-28 allows for this: communication latency means the message MAY show up after the request is done, even though the request SHOULD still be in flight when it is cancelled. The message concerned is `CancelledNotification`, whose method is `notifications/cancelled`.